An energy utility loads cloud Claude conversations into a database and displays them with a query sorted by time. Now and then two neighboring messages swap places, and the dialogue reads backwards for a moment.

The sort is what introduces the error. In transcripts from the Compliance API's remote session messages endpoint, open to Claude Enterprise organizations, a message's `created_at` is a commit timestamp. Consecutive messages can carry the same value, or values that are slightly inverted, so ordering by that field can scramble the sequence.

The order in which the endpoint returns messages, oldest first by default, is the one to preserve. A loader can store a position number as it walks each page's `data` array and sort on that column. In Python:

```python
position = 0
for response in pages:
    for message in response["data"]:
        save(message, position)
        position += 1
```

Here `pages` and `save` are the utility's own code.